**A pairing conversation about a nightly sync script**

Two engineers are reading a script that uses the Anthropic Python SDK with Claude Managed Agents (beta). It uploads files, creates sessions and then lists vaults.

**Ines:** I want one throttle for the whole script. What number goes in it?

**Tomas:** No single number fits. Managed Agents counts requests per minute for the organization, by group. Creating Agents, Sessions or Vaults gets 300 a minute. Everything else on those three resources gets 600. Environments get 60 for all their operations.

**Ines:** So `sessions.create` is in the 300 group and `vaults.list` is in the 600 group. Where do the uploads go?

**Tomas:** In neither. Files endpoints, like Skills endpoints, follow the Claude API's standard tier-based rate limits.

**Ines:** Say we overshoot on session creation. What comes back?

**Tomas:** Status `429`, with `rate_limit_error` as the inner error type in the usual error body. A `retry-after` header gives the wait in seconds.

**Ines:** Then I should wrap each call in a sleep-and-retry loop.

**Tomas:** The SDK already does that job. It reads `retry-after` and repeats the request automatically. You would parse the header yourself only if you dropped the SDK for raw HTTP.

**Ines:** Does the vault listing need a page loop?

**Tomas:** Not in Python or TypeScript. Iterating the list result follows the `next_page` cursor for you, forward only:

```python
for vault in client.beta.vaults.list():
    print(vault)
```